A 503 error with the code `cmek_key_unreachable` from the Claude Messages API means the request failed because Anthropic couldn't reach the customer-managed encryption key (CMEK), for instance during an outage of the customer's key management service. You can retry these requests. The Message Batches API needs no such handling from you: it retries them until the key is available or the batch expires.